**Q: `auto` is working nicely on my built-in Managed Agents tools. Should I just flip my MCP toolsets to it as well, for consistency?**

Only if you specifically want fewer approvals. In Claude Managed Agents, an `mcp_toolset` grants access to tools from a connected MCP server, and it defaults to the `always_ask` permission policy, which pauses calls until you send a `user.tool_confirmation` event. Under `auto`, the server evaluates each call and may run it directly, which means calls to a third-party service can go through with no one reviewing them. For that reason the recommendation differs by toolset: use `auto` on `agent_toolset_20260401`, and leave an `mcp_toolset` at its `always_ask` default unless reducing approval prompts is a deliberate choice.